**Why earlier output shows up as input**

Consider a guide that Claude writes over three requests. What the first request generated is counted as input to the second, and the output of both is counted as input to the third. The total cost of the turn therefore includes more than the original prompt and the generated text. This accounting applies to each resuming request in Resumable Messages, the Claude API beta that continues a paused turn with a resumption token.